**How to resume `pause_turn` in a manual Python loop (Claude API)**

Use this pattern when your Python code calls `client.messages.create` directly with server-side tools, such as web search or code execution, and your loop has no `pause_turn` handling yet. The value `"pause_turn"` in `stop_reason` marks an unfinished turn that the server will continue on the next request.

1. Place the block immediately after each request, ahead of any other check on `stop_reason`.
2. Append the paused content unchanged, as an assistant message.
3. Send the request again without adding a user message. The API resumes by itself because the conversation ends in a `server_tool_use` block, so "Continue." does not belong there.
4. Limit the number of resumes, and fail loudly when the limit runs out.

```python
for _ in range(5):
    if response.stop_reason != "pause_turn":
        break
    messages.append({"role": "assistant", "content": response.content})
    # once a response has a container, also pass container=<last container.id>
    response = client.messages.create(
        model="claude-opus-5-6", max_tokens=16000, messages=messages, tools=tools
    )
if response.stop_reason == "pause_turn":
    raise RuntimeError("giving up: turn still paused after 5 resumes")
```

The `range(5)` bound protects against an infinite loop, and the `RuntimeError` reports a turn that remains paused after five resumes.

Pay attention to the comment inside the loop. A `container` is the sandbox in which code execution runs, and the web tools' dynamic filtering can produce one too. After any response carries a `container`, every later request, resumes included, should pass the most recent `container.id` as its `container` parameter.

If your loop already appends a paused response and resends it, skip this block and add only a cap on the resumes.